After a move to a newer Claude model, a check that compared a tool's input against an expected string stops matching. The cause to suspect is a formatting difference in the serialized JSON: Claude model versions do not all escape Unicode characters and forward slashes the same way. This JSON escaping difference between model versions breaks string comparison on tool inputs in Claude API applications, which is why serialized input should be parsed and never matched as raw text.